**Sentry's bulk issue endpoint and its selection warning**

Sentry's bulk issue endpoint, `PUT/DELETE /api/0/organizations/{org}/issues/`, changes or deletes many issues at once. The `sentry-api` skill reference in Anthropic's claude-tag-plugins repository shows two ways to select them:

```
?id=1&id=2
?query=is:ignored
```

The reference warns that a request with neither selector changes or deletes up to 1,000 unresolved issues, and that an empty `query=` matches resolved issues too. A bulk PUT takes the same body as the PUT for a single issue.